**Q: I connected my bank accounts to Personal Finance in Claude. I'm ending my paid plan for good. The banks disconnect automatically when the subscription stops, don't they?**

They don't. Banks linked to Personal Finance in Claude stay linked until you unlink them yourself, and the end of your plan doesn't do it for you. Timing matters here, because you can't open Personal Finance after your paid plan ends. Since you don't intend to come back, unlink your banks before the plan ends. A cancelled Pro, Max, or Ultra plan stays usable through the end of the current billing period, so that is the time you have to do it.